**Fetching or updating an organization user from Go**

Given a user ID, a Go program can read or change that organization user at /v1/organizations/users/{user_id}. Reading uses GET and maps to `client.Organization.Users.Get` in the Anthropic Go SDK. Changing uses POST, carries an `anthropic.OrganizationUserUpdateParams` body, and maps to `client.Organization.Users.Update`. Either way the value handed back is an `*anthropic.OrganizationUser`.

```go
user, err := client.Organization.Users.Get(ctx, userID)

// body is an anthropic.OrganizationUserUpdateParams
updated, err := client.Organization.Users.Update(ctx, userID, body)
```